**Q: I'm new to Claude Code and saw an error about "null bytes" scroll past while Claude was reading files. Did I break something?**

You didn't, and there is nothing for you to fix. A path or pattern argument in one of Claude's file tool calls contained a null byte, a character that file systems and search tools can't accept. Six Claude Code tools check for it: Read, Write, Edit, NotebookEdit, Glob, and Grep. The message names the tool and the argument at fault, for example:

```text
Read file_path cannot contain null bytes (\0). Remove the null byte and try again.
```

Only that tool call fails. Claude receives the error as the tool's result, the turn continues, and the message itself tells Claude to remove the null byte and try again.